What gets easier, what changes in the day, and what stays with the person: these three points make up the case for using a new agent, and each group of users should hear its own version. An account of how the agent functions often leaves working habits unchanged, so training has to be paired with change management. That advice comes from the rollout-planning step of the idea-to-production playbook that Anthropic's forward deployed engineers use with enterprise customers.